`/plugins` is a command in the Claude Code VS Code extension. Typed into the prompt box, the input area at the bottom of the chat panel, it opens the plugins dialog:

```text
/plugins
```

That dialog is where plugins, which add skills, hooks, and Model Context Protocol (MCP) servers to Claude Code, get installed and managed from within VS Code.